Recipes in a meal-planning app sometimes end halfway through a step, while others end properly. The developer wants to tell a cut-off recipe from a complete one before showing it to a cook.

The `stop_reason` field of a Claude API response separates these cases. A value of `end_turn` means Claude finished its response naturally. With `stop_sequence`, generation ended because it hit a custom stop sequence. The truncated recipes carry `max_tokens`, meaning the output reached the limit set by the request's `max_tokens` parameter. The fix is to increase that limit or use streaming. In the Python SDK:

```python
response = client.messages.create(
    model="claude-opus-5-6",
    max_tokens=16000,
    messages=[{"role": "user", "content": "Write a lasagna recipe"}],
)
if response.stop_reason == "max_tokens":
    print("Cut off: increase max_tokens or use streaming")
```